**Effort default: `medium` on Claude Opus 5.6**

Effort defaults to `medium` on Claude Opus 5.6. Claude Opus 5, 4.8, 4.7, 4.6 and 4.5, along with Claude Sonnet 5.5 and Sonnet 5, default to `high`. A Messages API request that leaves effort unset still succeeds after the move, but it runs one level lower. Setting `output_config.effort` to `high` restores the old level, and testing several levels is another option. The field is `outputConfig.effort` in Java and PHP, and `OutputConfig.Effort` in C# and Go.

```json
{
  "model": "claude-opus-5-6",
  "max_tokens": 4096,
  "output_config": { "effort": "high" },
  "messages": [{ "role": "user", "content": "..." }]
}
```